**Self-hosted sandbox in Claude Managed Agents: does command output stay entirely on my machine?**

No. In a self-hosted sandbox (an environment with `config.type: "self_hosted"`), tools such as bash and the file operations execute inside your container, but each tool's inputs and outputs still travel to Anthropic's control plane. That flow exists so the model can see the results, since the agent loop runs on Anthropic's orchestration layer.

It helps to separate two things. The filesystem and the sandbox's network egress stay in your environment. What a tool call receives and returns is different: if a bash command prints some text as its result, that output goes to Anthropic's control plane.